Nothing reaches production at a bookkeeping startup until the product lead has read it, and that includes the reorganized notes of its invoicing agent. The developer assumes she must build a special viewer and an approval step.

Claude Managed Agents already leaves room for that review. A dream (research preview) is a job that reads a memory store and past sessions and writes a new store. At `completed`, the `memory_store` entry in the dream's `outputs` points to a fully populated store, and it is an ordinary one in the workspace. The lead can browse it in the Claude Console, or the developer can read it with the Memory Stores API.

After review there are two paths. An approved store is attached to future sessions as a `memory_store` resource, replacing the input store or sitting alongside it. A rejected store is discarded by deleting or archiving it.